**Q: New to Claude for Government. How do I make a coworker a tenant admin? She's just a regular user, so does she need a higher role first?**

She doesn't. The search for new tenant administrators covers everyone in your tenant who has an active account, whatever their role.

As an existing tenant administrator, go to the Admins page of the Claude for Government tenant admin portal and follow these steps:

1. In the **Add admin** section, start typing her name or email address.
2. Select her from the results.
3. Click **Grant admin** and confirm.

The change takes effect immediately. Keep in mind that this puts her on the tenant administrator list only; it doesn't make her an owner of any organization.